Switching `tool_choice` from `auto` or `none` to `any` or `tool` raises the automatic tool use system prompt from 286 to 406 tokens on two Claude API models. That prompt is what the API inserts to enable tool calls, and the counts hold when a request supplies one or more tools. The models with this 286/406 pair are Claude Haiku 5.5 and Claude Opus 5.